Two requests land on a customer success manager's desk. The sales team wants to hear how customers object to prices in their own words, and a large account has its QBR coming up, so she needs every past meeting with that client in one place.

Grain, a meeting capture and transcription product in the Claude marketplace, shows example prompts for both tasks in its listing. The first reads: "Find and clip recent moments where customers pushed back on pricing to share with sales." The second reads: "Create a project for AcmeCo with every meeting we've had with them so I can prep for our QBR." The first prompt asks for clips of specific recent moments, while the second gathers a client's whole meeting history into a project. She replaces AcmeCo with her account's name.